**Retrieval got worse after adding context: a likely cause**

A drop in retrieval quality after chunks were enriched with generated context can point to truncation. Certain embedding models accept only a fixed number of input tokens, and a chunk with context added in front may be cut short at that limit. Moving to an embedding model whose context window is larger is the remedy worth considering. This caution accompanies Contextual Embeddings in the Claude Cookbook guide on contextual retrieval from September 13, 2024, where Claude writes the context for each chunk.